In the archived riv2025-long-horizon-coding-agent-demo repository, CLAUDE.md lists three problems seen in the agent runs for issues #17 and #22. First, the frontend defaulted to localStorage because `VITE_API_URL` was never set. Second, the agent never polled SSM deploy-state, the deployment status record kept in AWS SSM; CloudWatch showed zero log entries for "deploy", "ssm" or "apiUrl". Third, the deploy-infrastructure workflow failed 3 times due to missing build steps, which commit `4a8867c` fixed. The model listed in the project's configuration on 2026-02-26 was `us.anthropic.claude-opus-4-6-v1`.